A dead server inside a Modal sandbox does not bring the sandbox down, says the Modal hosting guide in Anthropic's claude-cookbooks repository. Requests to the research agent simply fail while the sandbox remains up, because Modal never probes `GET /health`. What eventually removes the sandbox is the expiry of the `timeout=` value that was passed to `Sandbox.create`.